**The `efs-cases` Pub/Sub topic**

`efs-cases` is the Pub/Sub topic that receives bucket notifications when a platform sets up Enterprise Frontier Safeguards (EFS, in beta) for Claude on Google Cloud. Once notifications exist on an EFS bucket for the `review-cases/` and `review-notices/` prefixes, every new or updated file under them sends a message to this topic. Getting alerts takes one more step: the platform creates a Pub/Sub subscription for its ticketing or on-call tool.